Nadia runs a linter each time Claude Code finishes using a tool. The script writes its complaints to stderr and exits 0, and Claude carries on as though nothing was flagged.

Her script is a `PostToolUse` hook, which fires after a tool call, and Claude never sees stderr from a hook that exits 0. To surface a warning to Claude from a `PostToolUse` or `PostToolUseFailure` hook, the script should exit 2. Claude then sees the stderr, even though the tool already ran:

```bash
echo "Lint warning: unused import in the edited file" >&2
exit 2
```

Nadia also has a `PreToolUse` hook that writes diagnostics to stderr and exits 0. Those messages are meant for her. To read them on events such as `PreToolUse`, she enables debug logging in Claude Code.